For a large language model to read data held in another application, or to act inside that application, the two sides need an agreed way to communicate. An open standard fills this role by defining how language models talk to external systems, tools and applications. Its name is the Model Context Protocol, abbreviated MCP, and Anthropic describes it as the foundation that lets models access data and take actions.